For a rollout timeline, a project manager at an architecture firm wants the date each office's Slack workspace was set up for Claude, and she worries that later edits to its settings have overwritten that date. The Anthropic Terraform provider's `anthropic_beta_claude_tag_slack_workspace` data source, which reads a Slack workspace the organization has connected, exposes the value as `created_at`, a read-only string.

`created_at` is the time the workspace was set up, by whichever route. It does not change for as long as `id`, the workspace's identifier starting with `slws_`, does not change. Edits to settings therefore leave it alone while the `id` stays the same. The attribute that moves on a change to a setting is a separate one, `updated_at`, so `created_at` is the one for her timeline.